An investor's analyst is preparing notes on an Indian AI website builder. He wants to know how deeply it relies on its model provider and what it was trying next.

Anthropic's case study of Rocket (Rocket.new) speaks to both points. At the time it was written, Rocket's team was experimenting with Anthropic's Agent SDK for future capabilities, though those plans were still in early stages. The analyst should record that as exploration and not as a shipped feature.

On reliance, Vishal Virani, Rocket's CEO and co-founder, said: "We are using almost everything in the Anthropic system." He followed it with the company's aim for its users: "We don't want our users to have the cognitive load of putting more and more prompts to get the result." That aim fits Rocket's product, which generates complete websites from a single natural language prompt.